A quality manager at a molding plant controls the company's forms, and she wants to know what an AI-drafted quote will contain and whether it will look like the plant's own paperwork.

In Claude for Manufacturing, the quote-build skill treats the customer-facing quote as a controlled document, following `shared/artifact-style.md`. It uses the plant's own template, captured when the `onboarding` skill set the plant up, and never the plugin's house style.

The quote contains line items, prices, quantity breaks, lead time, the validity period, terms, and the assumptions and exclusions list. The terms cover payment, freight, packaging and liability. Each is written as the customer stated it, or as the plant's standard where the customer never stated one. If the template is unavailable, the skill uses a neutral structure and flags the missing template.